**Q: Say a customer types something messy like "I need a tent, sleeping bag, and stove for a weekend trip with two kids." What can the shopping agent in Anthropic's commerce blueprint do with that?**

A: That is Anthropic's own example, and it says the agent can take it from there. The shopping agent, built on Claude, can search the catalog and assemble the right set of items, including multi-item requests like this one. It can remember the customer's preferences and tailor what it suggests. Products, comparisons and the cart can appear right in the conversation, not just as text. Finally, it can build the cart and hand it to checkout.